Users of an event-page generator complain that its output looks machine-made: purple gradients, familiar fonts, predictable card layouts. People call this the "AI slop" aesthetic. With Claude Sonnet 5, a short system-prompt directive steers away from it:

```text
<frontend_aesthetics>
NEVER use generic AI-generated aesthetics like overused font families (Inter, Roboto, Arial, system fonts), cliched color schemes (particularly purple gradients on white or dark backgrounds), predictable layouts and component patterns, and cookie-cutter design that lacks context-specific character. Use unique fonts, cohesive colors and themes, and animations for effects and micro-interactions.
</frontend_aesthetics>
```

The snippet works well alongside two other ways of getting variety from Claude Sonnet 5: giving a concrete design spec, and having the model propose options before building. Developers who want a fuller treatment can use the frontend-design skill in the anthropics/claude-code GitHub repository, at `plugins/frontend-design/skills/frontend-design/SKILL.md`.